Breaking usage down by tag depends on each project's usage arriving together with its tag values. For organizations running Claude Desktop on a third-party cloud, the pairing shows up at their own telemetry collector, which gets a Cowork project's tag values, such as its client, with the usage for that project. This begins once the tags have been defined under `usageTags` in the Claude Desktop configuration, the setup step for the beta feature named Cowork usage tags.